A backend developer keeps five terminal tabs open, each with Claude Code working on a different ticket. Every few minutes she cycles through them to see which one has finished and which one has stopped to wait for her answer, and she often misses one.

Agent view was built for this. Claude Code 2.1.139, released May 11, 2026, added it as a Research Preview. It gave one list of every Claude Code session, whether the session was running, blocked on you, or done. She opens it from a terminal:

```
claude agents
```

With all five sessions in a single list, she can spot the one that is blocked on her without visiting each tab. She can run `claude --version` to confirm that her installation is 2.1.139 or later.